**Q: In the cookbook's Claude Skills reporting pipeline, the PowerPoint step reads the Excel file that was just generated, right? So if my spreadsheet numbers change, the slides follow?**

No. In the Claude Cookbook notebook "Claude Skills for financial applications" (October 15, 2025, Python), each document in the pipeline is a separate call with its own prompt and a single Skill: `xlsx`, then `pptx`, then `pdf`. The PowerPoint and PDF steps never receive the Excel output. Their figures are written directly into their prompts, as in these lines from the slide prompt:

```text
• Revenue: $3.2M (+15% QoQ)
• Customers: 850 (+8.9% QoQ)
```

The PDF prompt repeats the $3.2M revenue and 850 customers as fixed text too. If your data changes, those two prompts need updating.